**Lecture notes: the chain of trust behind machine access on Claude Platform**

Software that calls Claude needs an identity that doesn't belong to a person. The Admin API, which manages an organization's resources programmatically, models this with three linked objects.

The first object is the **federation issuer**, whose ID begins with `fdis_`. An issuer is an OIDC identity provider that you have registered. Registration is what allows that provider's tokens to assert workload identity for your organization.

The second object is the **federation rule**, prefixed `fdrl_`. A rule maps tokens from an issuer to a service account and to scopes. The issuer answers "whose tokens may speak for a workload?" and the rule answers "as which account, and with what scopes?"

The third object is the **service account**, prefixed `svac_`. It is a non-human identity, and two kinds of credential act as it: service account keys and Workload Identity Federation (WIF) tokens. A service account is therefore relevant even to a team that uses keys and has no federation in place.

All three families of endpoints share one credential requirement. They accept only an access token that carries the `org:admin` scope. A Console Admin API key (`sk-ant-admin...`) works for other parts of the Admin API but cannot create a service account, register an issuer or manage a rule.

These endpoints also don't apply to Claude Enterprise (claude.ai) organizations. An Enterprise organization authenticates with an Enterprise Admin API key created in claude.ai. Of the core resources (members, invites, workspaces, workspace members, API keys, service accounts, issuers, rules and organization info), only members, invites and organization info apply to it.